**I'm new to the organization side of the Anthropic Python SDK. How can I find out which spend limits are in effect for our organization?**

Call the `list` method on the `effective` sub-resource of `spend_limits`:

```python
limits = client.organization.spend_limits.effective.list()
```

Behind it is GET /v1/organizations/spend_limits/effective. The signature is `client.organization.spend_limits.effective.list(**params)`, so no ID is passed positionally. What comes back is `SyncPageCursor[SpendSummary]`, meaning a cursor-paginated list in which every item is a `SpendSummary`. Requests to raise a limit are a different resource, found at `client.organization.spend_limits.increase_requests`, so use `effective` when you want the limits themselves.